An administrator who looks for a way to keep Claude's model processing in the United States and finds no such setting should check the organization's plan type. On a Team plan or a legacy seat-based Enterprise plan, the option is absent. The feature in question, US-only inference, is limited to Claude Enterprise plans that are usage-based, so being on Enterprise is not enough by itself.